**`authToken()` versus `apiKey()` in the Anthropic Java SDK**

`authToken()` and `apiKey()` are the two client builder methods for passing a Claude API credential yourself in the Anthropic Java SDK. They accept different kinds of credential. `authToken()` takes an access token, such as one that Workload Identity Federation issues. `apiKey()` takes a Developer API key, as in this client:

```java
import com.anthropic.client.AnthropicClient;
import com.anthropic.client.okhttp.AnthropicOkHttpClient;

AnthropicClient client = AnthropicOkHttpClient.builder()
    .apiKey("my-anthropic-api-key")
    .build();
```